In TypeScript, a question for Claude travels as an object with `role: "user"` and a `content` string, placed in a `messages` array. Beside that array sit the model ID, such as `"claude-opus-5-6"`, and `max_tokens`, which is spelled with an underscore and set to 1000 in the Claude API quickstart. The whole object is handed to `client.messages.create` of the Anthropic TypeScript SDK and awaited.

```typescript
import Anthropic from "@anthropic-ai/sdk";

const client = new Anthropic();
const message = await client.messages.create({
  model: "claude-opus-5-6",
  max_tokens: 1000,
  messages: [
    { role: "user", content: "List three uses for leftover coffee grounds." }
  ]
});
```